Catch-up contributions at 50, penalty-free withdrawals at 59½, Social Security across 62-70, Medicare at 65, and required minimum distributions at the RMD age make up five age-based triggers for a client review. Each household's key dates are compared with this list so that anyone at or near a milestone appears under Planning Opportunities in the prep doc. The comparison is part of `/pre-meeting`, one of the skills in Claude for Financial Advisors, Anthropic's plugin for advisors.